Each time Mei hands front-end work to her Claude project, the results lack what her favorite plugin normally adds. The plugin works when she uses Claude on her own computer, and she wonders whether she has to copy its files somewhere for every task.

She doesn't. A project, part of the Projects public beta on Pro, Max, Ultra, Team and Enterprise plans, is one conversation in which Claude starts a thread per task. Threads that run as cloud sessions are called cloud threads, and they don't have plugins installed only on Mei's machine.

The place to fix this is her account. Mei goes to claude.ai/customize/plugins and enables the plugin for her claude.ai account. The cloud threads that Claude starts load the plugins enabled there. A thread that Claude runs on her machine through Remote Control is different: it uses what's installed on that machine.